**Q: PHP here. I see an idle event with `retries_exhausted`. How do I tell which thread it belongs to, and do I owe results for that thread's open calls?**

Match on `sessionThreadID`, the PHP name for `session_thread_id`. Java spells it `sessionThreadId`, and C# and Go use `SessionThreadID`. In a Claude Managed Agents (beta) session with async tools, check two conditions: the thread is idle, and its latest `session.thread_status_idle` event is the one with `retries_exhausted`. If both hold, you owe nothing for the calls that the thread made. The server closes those calls when the thread next runs, so drop them from the list of pending calls that you build after reconnecting.